The Claude GitHub App is one of two ways to connect GitHub to Claude Code cloud sessions. The user authorizes it during web onboarding. Sessions can then reach any public repository, along with the private repositories on which the Claude GitHub App is installed. A private repository without the app isn't covered by this method. It is the best fit for browser onboarding and for teams that want Auto-fix for pull requests.